Getting a change in front of the maintainers ends with a pull request that clearly describes what was changed. Before that, the work is written according to the project's coding standards, on a branch created in the contributor's own fork of the repository. Fork and branch, make the changes, submit the pull request: this is the development process that Anthropic sets for the Computer Use Demo quickstart in `anthropics/claude-quickstarts` on GitHub.